**Q: I've long used `@` in Claude Code for local files. Does it reach anything beyond my file system, like data exposed through MCP?**

It does. Besides files and directories, the `@` syntax in Claude Code can reference MCP (Model Context Protocol) resources. You write the resource reference inline in your prompt, just as you would a file path:

```text
Show me the data from @github:repos/owner/repo/issues
```

So `@` covers three kinds of target in Claude Code: a single file such as `@src/utils/auth.js`, a directory such as `@src/components`, and an MCP resource such as `@github:repos/owner/repo/issues`.